**Q: Beginner question: does it matter whose API key my sandbox script uses if it only looks things up?**

It matters a lot in a `limited` cloud sandbox. Under Claude Managed Agents (beta), a key from the session's organization can read agents, sessions, environments, deployments, vaults and vault credentials without hitting the sandbox errors. The same lookups return 403 with a key from another organization. That outside key also gets 403 when it reads memory stores, memories or memory versions, and when it archives vaults or vault credentials. These 403 responses reach sandboxes in stages from December 14, 2026, so move the calls that use another organization's key even if they still return data.